**Three ways an open MCP Resources proposal can be resolved**

Folded in, superseded, or explicitly scoped out: these are the outcomes that count as resolution for open proposals in the area of the Model Context Protocol (MCP) Filesystems Working Group, and resolving every such proposal is a criterion of its success. The charter, last changed 2026-10-27, described two as still open when it was written. One proposes `resources/create` and `resources/delete` and is SEP-2571. The other proposes `resources/stream` and is SEP-2532.